**There's a `usage_report` under `/v1/organizations/analytics/` for Claude Enterprise. Is that the legacy report with no date floor that people mention?**

No, the names are similar but the reports differ. The ones without a date floor are the legacy Admin API reports, `GET /v1/organizations/usage_report/messages` and `GET /v1/organizations/cost_report`, and only Console organizations have both.

The legacy Claude Enterprise reports under `/v1/organizations/analytics/` are `usage_report`, `cost_report`, `user_usage_report` and `user_cost_report`. They carry the same limits as the beta Usage and Cost Analytics endpoints (`/v1/organizations/analytics/usage` and `/v1/organizations/analytics/cost`): an earliest date of 2026-01-01, a lookback of 456 days, and a data delay of 4 to 24 hours. They won't return 2025 history, and they won't give you fresher same-day numbers.